Thousands of museum catalog entries need cross-checking, and an archivist's developer has built an agent on Claude Fable 5.1 that runs for many rounds. He has written an instruction telling Claude to fetch unrelated records at the same time. His question is where to put it, and his first draft states it once at the start.

For Claude Fable 5.1 in long agent loops, the instruction should be repeated. Send the parallel-calls instruction as a turn-scoped system message, meaning a system message scoped to that turn, after each round of tool results. The text can be the usual one:

```text
If you intend to call multiple tools and there are no dependencies between the tool
calls, make all of the independent tool calls in parallel.
```

His loop then has a fixed rhythm: run the tools, return their results, send the instruction, and let Claude take its next step.